Generating a long-term Amazon Bedrock bearer token (an API key for calling Claude without AWS request signing) and sending requests with it are controlled separately. An administrator who wants to prevent new long-term tokens from being made needs policies that control generation. One who wants calls with those tokens refused needs a different policy: Deny statements on the `CallWithBearerToken` action of the `bedrock-mantle` and `bedrock-runtime` endpoints, conditioned on `LONG_TERM`. That second policy blocks use only.